**How to introduce Claude Cowork to a team, following advice from two Miro champions**

Claude Cowork is Anthropic's product for non-technical knowledge work, in which Claude completes tasks autonomously. When Anthropic asked about the right starting point for a new team, Nicole Judson (Influencer Marketing Manager at Miro) and Betty Woods (Scaled Success Lead for Global Programs at Miro) gave the advice collected here.

**Pick the dreaded task.** Judson's rule is, "Start with the task you dread most, not the one that sounds most impressive." Hers was content review, a high-volume, tedious job with low creative reward.

**Nominate champions.** Woods called this her number one piece of advice. A few dedicated people follow updates, filter them down to what the team actually needs to know, and serve as the first line of defense for questions.

**Read how permissions work.** Early on, Woods was afraid to connect Google Drive or Gmail, worried that she might accidentally delete something or send an email she did not mean to send. The fear delayed workflows she could have built sooner, and it vanished once she read how permissions were structured. As she describes them, the user chooses the folders and tools Claude can reach, and Claude cannot touch anything else.

**Bring the future users into setup.** Judson recorded a Miro talktrack, a walkthrough of the project for her team, and had them test with mock content before going live. She said adoption happens when people see a tool solving a real problem from someone they trust.

**Expect to iterate.** The pitfall Judson named is believing you can "set it and forget it." Output is only as good as the context supplied, and getting the context right takes several tries.